**Code review on our `claude-haiku-5-5` integration flagged my sampling settings. I only pass `top_k`. Is that one fine?**

Remove it. Requests to Claude Haiku 5.5 should omit three parameters, and `top_k` is on the list:

* `temperature`
* `top_p`
* `top_k`

The guidance is to leave each of them out of the request, so delete the field instead of hunting for a better value. If you were tuning in the hope of changing how deeply the model works through a task, Claude Haiku 5.5 has a separate control for that. Adaptive thinking, where the model decides how much to think, is on by default, and the `effort` parameter steers its depth.